Tomás, a freelance developer who uses Claude without paying for a plan, has finished an add-on for tracking invoices and wants strangers to be able to find it. The place to be listed is the Claude directory, and the route there has three steps, as Anthropic set out on September 25, 2026. First he builds the plugin, a package of MCP connectors, Agent Skills, or both. Next he submits it through the directory submission portal. The plugin is listed in the Claude directory once it has been approved. One condition affects Tomás directly: the portal is open to developers on paid Claude plans, so he needs to be on a paid plan before he can submit through it.